**`Organization.Webhooks.New` (Anthropic Go SDK, beta)**

`client.Beta.Organization.Webhooks.New` creates an organization webhook endpoint. The beta method, part of the Anthropic Go SDK, takes a context and an `anthropic.BetaOrganizationWebhookNewParams` value, then sends POST /v1/organizations/webhooks. Its return type is `*anthropic.BetaNewOrganizationWebhookEndpoint`. That type is distinct from `*anthropic.BetaOrganizationWebhookEndpoint`, which `Get` and `Update` on the same service return.

```go
client.Beta.Organization.Webhooks.New(
	ctx context.Context,
	params anthropic.BetaOrganizationWebhookNewParams,
) (*anthropic.BetaNewOrganizationWebhookEndpoint, error)
```